**How to Start Using the Miro Plugin in Claude Code**

These steps cover a first session with the Miro plugin for Claude Code, from connecting a workspace to getting a summary or a diagram.

1. **Connect your Miro workspace.** This comes before any request. The plugin ships with the Miro connector, which uses OAuth and the Miro MCP server to link Claude to your boards.

2. **Share a board URL.** The URL tells Claude which board you mean.

3. **Say what you need in natural language.** The plugin contains custom skills, each built for a particular task, and the right one loads automatically from your description. Authentication, permissions and board formatting are also handled by the plugin automatically.

4. **Try one of the suggested prompts.** The plugin's marketplace listing offers four:
   - "Summarize the board [board URL]"
   - "Create a flowchart for the login flow"
   - "Extract specs from the board"
   - "Review PR 123 on the board"

The first two prompts line up with two of the plugin's skills. Exploring a board and summarizing what is on it is the job of /miro-browse. Diagram work belongs to /miro-diagram, which both creates diagrams and updates them. In the first prompt, replace the bracketed placeholder with the address of your own board.